**Service account workspace member endpoints**

The Claude API beta reference lists five service account workspace member endpoints: List, Create, Get, Update and Delete. Listing and creating use a workspace's `service_accounts` path, while the other three add `{service_account_id}`. Every one of the five requires an OAuth access token with the `org:admin` scope, and Admin API keys are not accepted.

```
GET    /v1/organizations/workspaces/{workspace_id}/service_accounts
POST   /v1/organizations/workspaces/{workspace_id}/service_accounts
GET    /v1/organizations/workspaces/{workspace_id}/service_accounts/{service_account_id}
POST   /v1/organizations/workspaces/{workspace_id}/service_accounts/{service_account_id}
DELETE /v1/organizations/workspaces/{workspace_id}/service_accounts/{service_account_id}
```